A research operations analyst named Hui Min Sokolov needs to poll a whole group of customers and wants to know whether she could watch a poll while it runs, or stop it after spotting a badly worded question.

The august connector for Claude, which sends surveys to segments of digital twins built from a company's user data, lists seven survey tools:

```
design_survey
create_survey
get_survey
get_survey_progress
get_survey_results
cancel_survey
list_surveys
```

The names map onto her concerns. `design_survey` and `create_survey` concern preparing and making a survey, `get_survey_progress` concerns how far along it is, and `cancel_survey` concerns stopping it. `get_survey` and `get_survey_results` point to fetching a survey and its answers, and `list_surveys` to seeing them all. The respondents here are august's twins, and the work happens directly in Claude.